A startup founder is racing toward launch day and wants Claude to write the public announcement, post it, and email the final agreement to a partner's lawyer. Claude Cowork, which can act through files, apps and connectors, fits the preparation but not the last step. A useful test is whether she would let a smart, quick colleague do the thing unsupervised. If not, Cowork isn't the right tool to carry it out. Sending a legal document to a counterparty, posting a public announcement and pushing a customer-facing change all fail that test. So she splits the work: Claude drafts the announcement and gets the agreement ready, and she reviews both, then posts and sends them herself.